`\$` is an escape syntax for skills that Claude Code added in version 2.1.163. Writing it in a command body includes a literal `$` before a digit:

```
\$
```

The same release changed how `CLAUDE_CODE_SESSION_ID` is passed when a session is started with `--resume`. From 2.1.163, stdio MCP servers receive the same `CLAUDE_CODE_SESSION_ID` value that hooks and Bash receive.